**No marketplace shown for a third-party plugin in Claude Code telemetry**

An administrator who sets `OTEL_LOG_TOOL_DETAILS=1` will see real plugin names in Claude Code's OpenTelemetry metric `claude_code.cost.usage`, yet may find no record of where a third-party plugin was installed from. That gap is expected, because the install marketplace is reported for official-marketplace plugins alone, even with that variable enabled. The attribute that carries the value for those plugins is `marketplace.name`.